**Q: I've never touched MCP, but I learn fast. I figured I'd start with "Model Context Protocol: Advanced topics" on Claude Academy. Is that a sensible first course?**

It isn't designed as an introduction. The audience for "Model Context Protocol: Advanced topics" is engineers who are building production Model Context Protocol (MCP) servers and need to understand the protocol's advanced capabilities. Claude Academy lists two things to have before you start. One is a basic understanding of MCP servers and clients. The other is familiarity with async programming patterns. Since you haven't worked with MCP yet, learn the basics of servers and clients first, and check that you are comfortable with async code. After that, the material on sampling, notifications, roots, and transports builds on what you know.